**Sequence of a `custom-connector` job, start to finish**

The `custom-connector` skill in the Claude for Manufacturing plugin links the plugin to plant systems by trying an ordered ladder of access methods, called tiers. A job follows a fixed order.

**Before the workflow.** Claude locates the plant setup with this command, run from the task's own folder and without ever using `cd` to enter the plugin:

```
python3 -I <this skill's folder>/../../shared/scripts/plant_setup.py find
```

The `setup_page_first` step follows, then a read of the profile at `profile_path` and of any rate at `rates_path`.

**The quick-start workflow.**

1. Identify the system precisely.
2. Scope the need.
3. Work the ladder in order.
4. Report the finding and its tier before building anything.
5. Pick the tier, and record why and what was ruled out.
6. Handle credentials narrowly.
7. Build only what was scoped, then map it onto the consolidated schema, the plugin's shared dataset format.
8. Test against real data.
9. Say how it will break.

**At the third item,** the opening check is whether the vendor has already shipped an MCP server. According to the skill, vendors often do so quietly, which makes this the good outcome that occurs most often and is most easily overlooked. It rates guiding an admin through switching the server on as more valuable than a week of wrapper code.

**At the sixth item,** narrow handling means that Claude accepts no credential in the conversation. Customer IT supplies credentials by a secure path, and they stay out of skill files, prompts and the chat.